**`client.files.download` in the Python SDK**

`client.files.download` fetches a file's content through the Files API in the Anthropic Python SDK. It succeeds only for files that skills or the code execution tool created:

```python
file_content = client.files.download(file_id)

file_content.write_to_file("downloaded_file.txt")
```

Here `file_id` identifies a generated file, whose metadata shows `"downloadable": true`. Anything you uploaded yourself has `"downloadable": false`, and passing its ID to this call returns a 400 error.